**Q: Context editing and compaction sound like the same thing to me. Does one beta flag cover both in Claude's C# SDK?**

Each has its own flag, tied to its own edit class. Context editing with `BetaClearToolUses20250919Edit` needs `context-management-2025-06-27` in the request's `Betas` list. The flag `compact-2026-01-12` belongs to compaction, whose class is `BetaCompact20260112Edit`, and it is the wrong flag for the clear-tool-uses edit. Pick the flag by looking at which edit class you construct. For context editing on a `client.Beta.Messages.Create` request in the Claude API C# SDK, the matching pair is:

```csharp
Betas = ["context-management-2025-06-27"],
ContextManagement = new BetaContextManagementConfig
{
    Edits = [new BetaClearToolUses20250919Edit()]
},
```